# How to follow the MCP Filesystems Working Group

The Model Context Protocol (MCP) Filesystems Working Group (WG) is working out how filesystem operations such as listing, search, reads and writes should apply to MCP Resources. These steps help a server or client author keep up with it.

1. **Find the channel.** The group's Discord channel is `#filesystems-wg`.
2. **Know who leads it.** Ola Hungerford (Nordstrom, GitHub `@olaservo`), Sambhav Kothari (Bloomberg, `@sambhav`) and Daniel Temesgen (Bloomberg, `@DanielTemesgen`) are the leads. All three hold an initial term.
3. **Confirm the meeting time before relying on it.** The charter lists a Working Session of 60 minutes, held biweekly, for technical discussion and proposal review. That cadence is provisional and is subject to change once the first working session sets it.
4. **Check what is being worked on.** In the charter as last changed on 2026-10-27, there were two active work items: a SEP (specification proposal) titled "Filesystem Operations for Resources", and taking up SEP-2571 with its author. Each had the status "Ideating", an empty target date and a champion marked TBD, so neither offered a delivery date to plan around.
5. **Understand how membership is granted.** WG Member sponsors are the authority for approving someone as a WG Member.
6. **Check scope before pitching an idea.** A parallel `files/*` primitive beside Resources and host-side sandbox semantics are among the topics listed as out of scope. Widening the group's scope requires Core Maintainer approval.